**The limit of the `defer_loading: true` exemption**

`defer_loading: true` on a tool definition takes that tool out of the comparison made by Claude's preserved thinking, and the exemption is temporary. The prefix check, run by models such as Claude Fable 5.1 on the Claude API, compares tools by full definition to decide whether a replayed `thinking` block is still valid. A deferred tool is skipped in that comparison until something references it. From the first reference on, it is no longer outside the comparison.